**Access control for a Slack data agent: Anthropic's Claude Tag deployment**

Claude Tag (public beta as of August 2026) is the foundation of the data analytics agent that Anthropic runs in Slack. It queries the warehouse as a service account, not as the person asking, so anyone who can mention the bot has the bot's data access. In an August 13, 2026 article, Clement Peng and Lily Zhao of Anthropic's Data Science and Data Engineering team summarized their posture: such an agent "is a shared read replica of your governed warehouse," and the team tries to scope it that way.

Three of the team's practices show how it does so.

*Channel membership counts as an access grant.* Once Claude Tag joins a channel, its members can in effect read whatever the agent can query. Anthropic made the rule explicit. A data-team member adds Claude to a channel, and the data team owns the channel list.

*Each query is labeled.* Every warehouse query carries labels for the surface, the conversation, and the requesting user, the last where Slack provides it. Nothing is enforced by these labels at query time. Their value comes afterward, in cost attribution and audit trails, such as finding out who asked the question that scanned 4 TB.

*The connection path is written into the skill.* A skill is a markdown file of natural language instructions that Claude can reference. Anthropic's warehouse skill has a dedicated section on connecting by CLI, direct API, or an MCP server, with the exact authentication for each. The authors say this separates a clean failure ("I can't reach the warehouse from this surface; here's why") from a confusing one, such as a query silently run against the wrong project or an auth prompt relayed somewhere it shouldn't be.